Event notifications from the Claude API have stopped reaching Sofia's server at a media agency, and the endpoint is marked `"disabled"`. She wants to know whether a teammate switched it off or Anthropic did.

An organization webhook endpoint, the HTTPS URL that receives organization event deliveries, carries a `disabled_reason` string. It explains why Anthropic disabled the endpoint automatically. The string is empty in two cases: when the endpoint is enabled, and when the organization disabled it itself. Sofia reads it together with `state`, the field saying whether deliveries are sent. A `state` of `"disabled"` with text in `disabled_reason` points to Anthropic, while `"disabled"` with an empty string points to her own organization.

Organization webhook endpoints are in beta (header `anthropic-beta: webhooks-2026-10-07`), are turned on by Anthropic for each organization, and are unavailable with HIPAA readiness enabled.